Dmitri operates a deployment assistant where a model classifier normally reviews shell commands and network requests. Occasionally a request reaches his app without that review, and he wants the on-call engineer to know the difference before clicking approve.

That reviewing setup is the `"auto"` permission mode of the Python Agent SDK, and version 0.2.194 or later flags the case. In the `ToolPermissionContext` given to the `can_use_tool` callback, `auto_mode_unchecked` is `True` when Claude Code asks the app in place of auto mode's safety check. The app should show a person the `decision_reason` text and say that auto mode didn't check the call. A `PermissionResultAllow` covers only that call, and Claude Code drops any `updated_permissions` returned, so an "always allow" button has no effect there.

```python
def warning_text(context):
    if context.auto_mode_unchecked:
        return f"Auto mode didn't check this call. {context.decision_reason}"
    return None
```